**`agent.tool_execution` spans in a turn**

`agent.tool_execution` spans record tool calls in Claude for M365 (Claude for Excel, PowerPoint, Word, and Outlook) telemetry sent to a custom OpenTelemetry collector. To find the ones for a turn, follow the trace ID of the turn's root `agent.query` span to its descendants and order them by timestamp. Three attributes describe each call:

- `tool.input`: what was attempted
- `tool.output`: the result
- `tool.accept_decision`: whether the add-in required the user's approval before the tool started